**Is the code execution sandbox thrown away after every Claude API request? I'd hate to regenerate my working files each time.**

It isn't discarded after one request. The containers used by the Claude API's code execution tool persist for 30 days and can be reused across requests. A container is the isolated environment where Claude runs code and writes files, and reusing one maintains state such as those files.

To reuse a container, extract `container.id` from a response and pass it as `container` on subsequent requests. If a later response has no `container`, keep the ID you already have. For example, a cleaned CSV that Claude writes in one request can be charted in a later request that passes the same container ID within the 30-day lifetime.